**How to run the claude-cookbooks classification evaluation with Promptfoo**

These steps run the Promptfoo evaluation that accompanies the classification guide in Anthropic's claude-cookbooks repository (`capabilities/classification/evaluation`).

1. **Install node.js and npm.** Promptfoo needs both on your system. You can then install Promptfoo with npm or run it directly with npx; the cookbook's commands use npx.

2. **Open a terminal in the evaluation directory** (`./evaluation`). Skip `npx promptfoo@latest init`, because the directory already contains an initialized `promptfooconfig.yaml`. That file orchestrates the run and defines the prompts, providers, tests, transform and output path.

3. **Define two environment variables** before running anything:

```
export ANTHROPIC_API_KEY=YOUR_API_KEY
export VOYAGE_API_KEY=YOUR_API_KEY
```

4. **Start the evaluation** from the `evaluation` directory:

```
npx promptfoo@latest eval
```

5. **Raise the concurrency if you want to.** The default concurrency of requests is 4, and the `-j` flag increases it. This command sets it to 25:

```
npx promptfoo@latest eval -j 25
```

6. **Read the results.** Once the evaluation is complete, the terminal prints a result for each row in the dataset. Return to the tutorial notebook, `guide.ipynb`, to analyze them. Promptfoo can also write results to an output file in many formats, at the path that the configuration defines, and its web UI is an alternative way to view them.